**Q: My prompt evals in the Claude Bedrock course feel slow. Should I just crank the parallelism as high as it goes?**

Start low instead. In Claude Academy's "Claude with Amazon Bedrock" course, the Python `PromptEvaluator` class wraps the evaluation pipeline and handles both dataset generation and model grading. It supports concurrency to speed up evaluation, which you set when you create the evaluator:

```python
evaluator = PromptEvaluator(max_concurrent_tasks=5)
```

The course's advice is to begin with a low concurrency value, like 3, to avoid rate limit errors. From there, adjust `max_concurrent_tasks` based on your API quota. The `5` in the example shows the syntax, and the suitable number for you depends on that quota.